**My handler for Claude Managed Agents custom tools has a catch-all that replies to every call, so nothing is left hanging. Any case where that's wrong?**

Yes, a call whose `evaluated_permission` is `deny` is the exception. That field on the `agent.custom_tool_use` event carries the permission decision for the call, and `deny` has two consequences. The client never runs the tool, and the client never sends an answer for it.

In the Java SDK (beta namespace, `client.beta().sessions().events()`), your catch-all therefore must not send a `BetaManagedAgentsUserCustomToolResultEventParams` for a denied call, not even one whose text says that the call was refused. Put the permission check at the top of the handler: skip `deny` entirely, and confirm an `ask` before the tool runs.